**Archiving a finished matter in the product-legal plugin**

When a client engagement (a matter) ends, Anthropic's claude-for-legal product-legal plugin has its folder moved from `matters/<slug>/` into `matters/_archived/<slug>/`. Ahead of the move, Claude verifies that the folder is there and adds a "Closed" entry, dated today, to the matter's `history.md` log. The `Active matter:` line in the practice-level CLAUDE.md is reset to `none — practice-level context only` if it pointed at the matter just archived. The matter-workspace skill defines this sequence for its `close` subcommand:

```
/product-legal:matter-workspace close <slug>
```